**Q: Is it true that the last step of TRES Finance onboarding can bundle small items like gas fees and staking rewards into fewer entries?**

Yes. Step 8 (Rollup Rules) is the final step of the `tres-onboarding` skill in the TRES Finance plugin for Claude Code, and it invokes `tres-rollup-rules`. That skill helps you identify wallets with high transaction volume and create rollup rules for them. A rollup rule consolidates small sub-transactions, such as gas fees and staking rewards, into cleaner aggregated entries, and the rules you create can be daily or monthly. The step is conditional: if no wallets need rollup rules, it is skipped and onboarding moves to the closing summary.